**The Vapi Plugin for Claude**

Vapi is one of the plugins listed in the Claude marketplace, at claude.com/marketplace/plugins/vapi. Its listing gives it a single purpose in three parts: to let a user build Vapi voice AI agents, test them, and manage them, all from Claude.

The plugin bundles two kinds of component. The first is the Vapi connector, through which calls can be placed. The second is a set of skills, which tell Claude how to act when doing Vapi work. The skills span nine subjects:

1. assistants
2. prompts
3. tools
4. calls
5. squads
6. phone numbers
7. webhooks
8. structured outputs
9. simulations

Calls through the connector come with two conditions, according to the Vapi listing. One concerns the user: a call made through the connector needs that user's approval. The other concerns the person on the receiving end: the call opens by saying that an AI assistant is calling on the user's behalf. The approval involves the person who asked for the call, and the opening statement tells the person who answers both that the caller is an AI assistant and that it is acting for someone else.